**`load_test_mode`**

`load_test_mode` is an optional `gateway.yaml` block, requiring Claude Code v2.1.282 or later on the gateway server, that load tests a Claude apps gateway without calling a model provider. The gateway builds and signs each provider request as usual, discards it, and streams a canned reply through its normal response path. That reply is filler text whose first sentence says it is canned. Never turn the mode on for a gateway that developers use, because every request gets the canned reply. While it's on, the gateway logs a `load_test_mode is on` warning at boot and marks each `inference` audit event with `load_test: true`.